Ingrid operates a weather tool on several servers behind a load balancer. She has been pricing a shared database only so that a user's answer to a mid-call question can be matched to the waiting call.

Her tool is ephemeral, meaning it accumulates no server-side state. The ephemeral tool workflow in the Model Context Protocol (MCP) proposal SEP-2322, "Multi Round-Trip Requests" (created 2026-02-03, Final), removes that need in four steps:

1. The client sends a tool call.
2. The server returns a single incomplete response, which may hold `inputRequests` and `requestState` and which terminates the original request.
3. The client sends a new, completely independent tool call carrying `inputResponses` and the same `requestState`.
4. The server returns the final tool call result.

The server handling step 3 needs only what that request contains. The SEP calls this mechanism a breaking change, and the current MCP specification is authoritative.